Navigating prediction markets by subject matter, instead of by venue-specific tags, relies on a shared classification of events. One such hierarchy has five levels, from the top down: category, supersector, macrosector, midsector and subsector. It is called the Prediction Market Classification System (PMCS), and the Claude connector Lukka Prediction Markets Data MCP uses it to classify events.